**Decision Guide: Which Terms Govern Your Use of Claude?**

Two questions determine whether Anthropic's guidance on its Data Processing Addendum (DPA) describes your situation. Answer them in order.

**1. Do you reach Claude through a third-party platform or service provider?**

If yes, look to that platform's contract. Whenever you access Claude via a third-party platform or service provider, the third-party platform's terms of service govern that use of Claude.

If no, continue to the second question.

**2. Is the Anthropic product commercial or consumer?**

Anthropic sorts its products into two groups:

- *Commercial products*, for example Claude for Work and the Claude API.
- *Consumer products*, for example Claude Free and Claude Pro.

For a commercial product, Anthropic's explanation of how to view and accept the DPA applies to you. Under that explanation, the DPA is part of Anthropic's Commercial Terms of Service through automatic incorporation, so those terms are the place where the addendum takes hold.

For a consumer product, that explanation is not the one written for you. Anthropic addresses products such as Claude Free and Claude Pro separately.

**Outcomes by situation**

- Using the Claude API from Anthropic: commercial product, with the DPA incorporated into the Commercial Terms of Service.
- Using Claude for Work: also commercial, with the same result.
- Subscribing to Claude Pro or using Claude Free: consumer product, covered by separate guidance.
- Using Claude through another company's platform or service: that platform's terms of service govern the use.

The product names above are examples of each category and are not presented as complete lists.